Before assuming that a Legacy ZDR (legacy zero data retention) agreement applies to a Claude API request, check the model as well as the feature. Some models require data to be retained for 30 days unless the organization qualifies to use them with zero data retention, and the Legacy ZDR rule is stated model by model in the model-specific data retention requirements. Anthropic's term for this group is Covered Models.